**`organizationInstructions` in Code sessions**

`organizationInstructions` is a Claude Desktop on 3P (third-party) configuration key whose text is appended to the system prompt of each Code session. It comes after Claude Code's own system prompt rather than replacing it. Instructions in `CLAUDE.md` still apply alongside it. As an always-applied key, it is passed directly to the Claude Code process and takes effect on every Code session.